How severe a vulnerability is, which CWE (Common Weakness Enumeration) category it falls under, what impact it could have, which steps reproduce it, and what path to remediation is suggested: a developer receives all five of these details for each finding. They come from Scan Codebase, the option in the Claude Security plugin for Claude Code that scans an entire repository. The plugin is in beta.